**Stopping Claude Code Review on one repository without removing it**

Sometimes a single repository should stop getting Claude's pull request reviews but stay listed in the **Repositories** table, where it appears as Off. This doesn't block every review: if the repository has a Claude Approvals policy file, that policy may go on starting billed reviews until someone changes it or turns off Approvals. An Owner or Claude Ship admin makes the change in claude.ai's **Organization settings > Claude Ship**, where clicking **Edit** on the row reveals the **Code review** switch.